The Set Up Slack Channel request of the beta Claude Tag API can be repeated. If the Slack channel is already set up, the existing channel is returned. This holds however the setup came about: in claude.ai, by Claude's first use in the channel, or by an earlier request.

```
POST /v1/organizations/claude_tag/slack_channels
```